**Which share capture objects to delete in the Zoom Windows example**

When screen share capture ends in the partner-built Zoom plugin's Windows Meeting SDK example (anthropics/knowledge-work-plugins), two objects get an explicit `delete`: the renderer delegate that receives frames and the listener that receives share events. The share renderer is treated differently. Its pointer is only cleared to `nullptr`, since, according to the comment in the code, "Renderer will be destroyed when unsubscribed". These steps follow a call to `stopShareCapture()`, and together they make up the function `cleanup()`.

```cpp
stopShareCapture();
g_shareRenderer = nullptr;      // not deleted
delete g_shareDelegate;
delete g_shareEventListener;
```